Requests from an earlier Playwright run against Anthropic's computer use demo do not show up in a later one, because each run starts a new Streamlit session. Sending the prompt and saving the log therefore have to happen within a single run. The `verify` skill in the claude-quickstarts repository records this as a gotcha, and the log in question is the one shown under the demo's "HTTP Exchange Logs" tab.